**Turning off Claude Code file snapshots outside the terminal**

If you work in the desktop app's Code tab or the chat panel of the Claude Code VS Code extension and want no snapshots of Claude's file edits, the `fileCheckpointingEnabled` key is the wrong tool. Edit `~/.claude/settings.json` on whichever machine runs the session and add this `env` entry:

```json
{
  "env": {
    "CLAUDE_CODE_DISABLE_FILE_CHECKPOINTING": "1"
  }
}
```

Terminal sessions lose their snapshots too once this variable, `CLAUDE_CODE_DISABLE_FILE_CHECKPOINTING`, is in place.